Claude Fable 5.2 defaults to `high` effort on the Messages API, and at that level it scored 93.5% on Anthropic's internal agentic-coding benchmark for $5.39 USD per attempt. Turned down to `low` effort, Claude Fable 5.2 scored 88.9% for $1.05 USD per attempt. In both runs the model worked alone, with no advisor, and had one attempt at each of the 370 repository tasks, which are graded by the repositories' own tests.